**Windows-MCP: minimum requirements**

Windows-MCP, the open-source MCP server that enables Claude to interact with the Windows operating system, has two minimum requirements. The first is Python 3.13+, meaning version 3.13 or later. The second is the UV package manager, for which the plugin's Claude marketplace listing gives this install command:

```
curl -LsSf https://astral.sh/uv/install.sh | sh
```